Before Luis can make his company's OAuth 2.0 server trust Claude's identity tokens, he needs the exact values to verify against, and he'd rather not guess them. The Claude Tag console shows them without registering anything.

As an organization Owner or an admin with full Claude Tag management permission, Luis opens **Federated agent access** in the Claude Tag admin settings and follows these steps:

1. In **Authorization servers**, click **Connect an authorization server**.
2. Enter the token endpoint in **Token endpoint**.
3. Enter the server's issuer identifier in **Issuer URL**, or leave it empty if the server requires the token endpoint URL as the audience.
4. From the **Set your authorization server to accept these values** card, copy the **Issuer**, **JWKS URL**, **Audience**, and **Subject prefix** rows.
5. Click **Cancel**.

Canceling is intended: Luis registers the endpoint later, after he has configured the server with those values.